Owen keeps his savings partly in crypto and is cautious about anything that touches his wallet. Before letting Claude look into his address, he asked a friend whether an assistant with blockchain access might send his coins somewhere by mistake.

With the Etherscan connector for Claude, the listing's answer is that it cannot happen through these tools. The Claude marketplace listing says: "Every tool is read-only: it retrieves public blockchain data and never signs transactions, moves funds, or modifies state." Signing is the step that authorizes a transaction, and state is what the chain currently records, such as balances. Owen can ask Claude for his balance with `get_native_balance` or his history with `get_transactions`, and by the listing's account those tools only fetch data that is already public.